A hiking guide asks a planning chat for a multi-day itinerary and wants to see what the second assistant said about the draft, and whether anything remains unconfirmed. The road trip planner quickstart, built on Claude Managed Agents, renders the review in two places fed by the same events.

The chat shows two chips: "to Plan reviewer" for the draft going out and "from Plan reviewer" for the critique coming back. The rail beside it shows `session.thread_created`, then both `agent.thread_message_*` events with their full text, then the thread's status events as it goes idle. The guide should also read the end of the answer. The planner, configured on `claude-sonnet-5`, closes its final reply with a "Reviewer flagged" line when the critique raised something it could not verify from the APIs.